**Workforce Identity sign-in, Claude Desktop on 3P: confidential or public client in the IdP? Where does the redirect land?**

Public. Register a native OAuth client in your IdP with no client authentication and with PKCE required, because Claude Desktop sends no client secret in the in-app Workforce Identity sign-in to Google Cloud's Agent Platform (formerly Vertex AI). The redirect arrives at `http://127.0.0.1:<port>/callback`, and the operating system picks the port afresh on each sign-in. That varying port decides which URI you register: `http://127.0.0.1/callback` for an IdP that allows loopback redirects on any port, or a fixed-port URI, with the `redirectPort` field of `inferenceVertexWorkforceOidc` set, for an IdP that demands an exact match.